A platform engineer keeps a few agents running on repeat, one watching pull requests and another refreshing a team dashboard. He wants to know when each will run again. Agent view in Claude Code, the list of all a user's sessions, shows this directly: looping jobs display their next run time right in the list. Managing long-running agents was one of the patterns Anthropic said it had seen from early users when it introduced agent view on May 11, 2026. The examples it named were "PR babysitters, dashboard updaters, and other looping jobs." To check on his own loops, the engineer runs `claude agents` from the terminal, or presses the left arrow from any session, and reads the next run time in the list.